Lena, a technical writer at a company on Claude's Team plan, wants everyone to be able to pick up a style-guide workflow without her sending it around. A colleague mentioned a button for offering it to the whole company, but Lena's screen doesn't show one.

The button is "Publish to org", which publishes a skill, a packaged workflow for Claude, to a Team or Enterprise organization. It can be missing for two reasons. The organization's Publishing setting may be turned off, or the skill may not be one that Lena created.

She should consider authorship first. Skills shared with her, Anthropic's built-in skills, and skills installed from the organization's library can't be published. If she wrote the style-guide skill herself and the button is still absent, her next step is to check with the organization owner, since publishing depends on an owner having turned it on.